To track how full each conversation is, the developer of an insurance claims assistant adds up the text that customers type. His totals come out far below what the requests really consume, because the assistant also handles damage photos, policy documents, and database lookups.

On the Claude API, everything in the request counts toward the context window, the text Claude can reference when generating a response. That covers the system prompt, the tool definitions, and every message in `messages`, including tool results, images, and documents. The output Claude generates for the turn counts as well, and so does its extended thinking.

His tally needs to include the photos, the policy files, the lookup results, the tool definitions, and the reply. The `usage` field in each response reports what the request consumed.